**Q: My product manager lives in spreadsheets and wants to try prompting exercises for Claude. Does Anthropic have anything in that format?**

Yes. Anthropic's Google Sheets prompting tutorial is an interactive spreadsheet, offered as a starting point for people who learn interactively:

```
https://docs.google.com/spreadsheets/d/19jzLgRruG9kjUQNKtCg1ZjdD6l6weA6qRXG5zLIAhC8
```

It is a lighter-weight version of Anthropic's prompt engineering tutorial. There is also an example-filled GitHub tutorial on prompt engineering fundamentals, `anthropics/prompt-eng-interactive-tutorial`. That one was written for Claude 3 models, so "Prompting best practices", Anthropic's living reference for Claude prompting techniques, takes precedence where the two differ.